Fifty cents is written "50" and $25.00 is written "2500" when setting a session's cost cap with the Anthropic Terraform provider, because the figure is expressed in minor currency units, which are cents for US dollars. It must be an integer without leading zeros, and it is quoted as a string to keep float rounding out entirely. The `anthropic_beta_deployment` resource takes this required value as `budget.limit.max_list_cost.amount`.

```terraform
max_list_cost = { amount = "50", currency = "USD" }
```